A legal operations analyst has not yet connected her team's shared drive, chat tool or scheduler, and asks what still works in the meantime.

The privacy-legal plugin in Anthropic's claude-for-legal GitHub repository answers this in the "Available integrations" table of its practice profile, which gives each of three integrations a status and a fallback. Two fallbacks concern the policy-monitor sweep, which looks for drift between practice and the written privacy policy.

- Without document storage (Drive / SharePoint), outputs are saved locally and the sweep runs in direct-query mode only.
- Without Slack, breach and triage notifications are delivered inline instead of posted.
- Without scheduled tasks, the sweep runs on demand only.

Once she connects something, this command re-checks availability and updates the table without repeating the interview:

```
/privacy-legal:cold-start-interview --check-integrations
```